The same long style guide opened every request that a comic-book publisher's dialogue editor sent to Claude in the summer of 2024. Only the page of script at the end changed. To save time and money, the developer had started deleting rules from the guide, and the edits suffered.

Prompt caching suited this pattern. It lets a developer cache prompts and reuse them, and it became available as a beta feature in the Claude API on August 14, 2024. The unchanging style guide was the content worth caching, so it could stay whole and be reused across requests.

Anyone adopting prompt caching in August 2024 was building on a beta. That status ended on December 17, 2024, when prompt caching became available in the Claude API without a beta header.